**The site restricts framing and shuts Claude out**

Last quarter, Wen's team limited which pages may frame their lesson-planning website. Now Wen is embedding that website in an MCP App in Claude, and the view (one rendered instance of the app's UI) opens without it. The developer console on the Claude page shows a Content Security Policy error that names `frame-ancestors`.

This error has two possible causes. The site's header may leave out the sandbox host or `https://claude.ai`. Alternatively, the view may have no fixed sandbox host. The sandbox host is the host under `claudemcpcontent.com` that a connector's views load from. Without `ui.domain` set on the view's `ui://` resource, each conversation has a different host. With it set, conversations can share one host, though Wen shouldn't depend on that in every conversation. Wen checks the header for both entries and then checks `ui.domain`.